Seven days for non-serious adverse events (AEs) and 30 days for serious adverse events (SAEs), counted from the last day of study participation, mark the end of the period in which a designated role records reportable events; the period begins once informed consent is obtained. The investigator inquires at every visit about AEs and SAEs since the previous one, and follow-up continues until each event resolves or stabilizes. These figures are customizable example text in 8.3.4 of FDA-Clinical-Protocol-Template.md, in Anthropic's anthropics/healthcare clinical-trial-protocol skill.